**`execution_identity` in the Anthropic TypeScript Foundry SDK**

`execution_identity` was added to Managed Agents agents in version 0.6.0 of the Anthropic Foundry SDK for TypeScript, released on 2026-10-14. The release notes classed it as an API feature. It was one of two features in that version, the other being native support for OpenTelemetry tracing in the client. The name is spelled in snake case, with an underscore between the two words.